The Claude Opus 4.7 tokenizer, which Claude Fable 5, 5.1, and 5.2 and Claude Mythos 5, 5.1, and 5.2 use, turns the same prompt into more tokens than models before Claude Opus 4.7 do. The increase is roughly 30 percent. That figure is approximate, since the exact growth depends on the content, so a specific workload is best measured with Claude's token counting endpoint.